# Timeline: the planned rollout of MCP SDK tiers in late 2025

The Model Context Protocol (MCP) proposal SEP-1730, created on 2025-10-29, classified MCP SDKs into three tiers of support. It came with an implementation plan. The items below are what was planned; the proposal is Final and preserved as a record of the accepted design, and it does not reflect later changes to the protocol.

| Planned step | Target |
| - | - |
| Finalize the simplified conformance test suite | Nov 4, 2025 |
| SDK maintainers self-assess and apply for tiers | Nov 14, 2025 |
| Initial tier assignments | Before the November spec release |
| Implement full compliance tests | No date given |
| Implement automatic issue tracking analysis for SDKs | No date given |

The first row refers to a stopgap. A comprehensive proposal for conformance testing was in progress and would take some time to implement, so the authors wanted at least some automated check of whether an SDK offered a full set of features. That simplified suite started on the server side. The reasoning was that the ecosystem had many more servers than clients, and that most developers who pick up an SDK are server implementers.

The rollout was designed to break nothing. SEP-1730 added a new classification system with no breaking changes, so existing SDKs continued to function. Classification was opt-in initially, and existing SDKs were given a grace period in which to achieve tier status.